**Do async tools change the `requires_action` rule for system context?**

*As I understand Claude Managed Agents, a session in `requires_action` always refuses `system.message` paired with a user message. I use async tools. Same for me?*

Async tools are the exception. The general rule covers a session that is idle with `stop_reason: requires_action`, meaning blocked on `user.custom_tool_result` or `user.tool_confirmation`. There, a `system.message`, which appends system-level context, is accepted only after a tool result event in the same request.

With async tools, it can also follow a `user.message` in the same request. Put the `user.message` first and the `system.message` after it in the `events` list sent to `POST /v1/sessions/{id}/events`. The model gate still applies, so the agent's primary model must support `system.message`, as Claude Opus 4.8 and later do.